**Q: We render the user's message optimistically before the Claude Managed Agents session confirms it. What's the standard way to match our local bubble to the `event.id` that shows up on the stream?**

That mapping is application-specific, so you design it yourself. Two approaches are typical. One uses the return value of `events.send()` (in the TypeScript SDK, `client.beta.sessions.events.send(...)`) to link the local message to the server-assigned ID. The other relies on FIFO (first in, first out) ordering, pairing your oldest unmatched local message with the next new `user.message` ID. Once linked, the event's `processed_at` field tells you whether to show it as queued (`null`) or acknowledged (a timestamp).